The Claude connectors directory is a catalog of tools that connect to Claude. Anthropic introduced it on July 14, 2025, in a post titled "Discover tools that work with Claude." Users can explore the listed tools and try them with a single click. The post summarized the directory with the line "Browse and connect Claude to your favorite apps and tools with one click."